Mariana runs a small translation business and has to reach a conference abroad on a tight budget. She already uses Claude for her daily work and would like to look at flights there, including trips that mix carriers, since one airline's schedule may not suit her dates.

GoVola is a plugin listed in the Claude marketplace on claude.com that covers this need. It can be added to Claude to search for flight offers. According to its listing, GoVola lets users search and compare routes and prices across airlines and discover alternatives, including multi-airline combos, so that they can pick the best fit for their time and budget. Those combos match Mariana's interest in mixing carriers.

To get it, she opens the listing at https://claude.com/marketplace/plugins/govola and selects "Add to Claude", which opens in a new tab.